**I figured a 403 from the Claude Tag API always meant missing scopes, but this response doesn't say anything about scopes. What else causes it?**

Scopes are only one cause. Check whether the response holds `error.details.error_code`. In the Claude Tag API (beta, Claude Enterprise organizations only), a `403` with a code points to the kind of key, its scopes, or a change that your organization can't make. For example, `api_key_scope_missing` is the scope case.

When there's no code, look at where the request came from. A call made from a Claude sandbox with restricted network access can return `403`, and the fix is to send it from outside the sandbox. The other cause to check is whether your organization uses a customer-managed encryption key, which affects certain Bundle requests.